# Decision guide: when should Claude Desktop stop and ask?

The December 8 and 9, 2026 releases of Claude Desktop changed where approval questions appear. Start from the result you want.

**You want one trusted tool to run freely while the rest of its MCP server asks.** In third-party (3P) deployments, use `toolPolicy` in `managedMcpServers`: set a wildcard such as `"*"` to `ask`, and set the trusted tool to `allow` by its exact name. Version 18.57950.1 (2026-12-08) stopped such a tool from asking at every call in Chat and Cowork. Code is the exception, because Claude Code's usual approval still applies there.

**You want a person to approve mail, calendar changes and Teams posts.** Use `ask` in `toolPolicy` for the built-in Microsoft 365 connector. From v18.57950.1 in 3P deployments, an `allow` that names such a tool counted when device management or the Admin Console set it, including an `allow` set earlier. Chat and Cowork on people's computers then don't ask.

**You want `mv` to run without a question in Code.** Add an allow rule such as `Bash(mv *)`. Version 18.57950.2 (2026-12-09) made Accept edits mode ask before `mv` unless such a rule approves it.

**You want a scheduled Cowork task to complete a step that needs permission.** Answer within two hours. In 3P deployments, v18.57950.1 began declining a request that had no answer after that time. Claude then finishes the task without that step and without any later step that needs approval. Previously the task waited until you answered.